**Unsure about client health details and Claude? Ask counsel first**

Before staff type any client health details into Claude, a nonprofit that doesn't know its legal position should get an answer from its own legal counsel or compliance lead. Anthropic is the wrong party to ask, since the answer varies with what services the nonprofit delivers and for whom it delivers them. The question being settled is whether HIPAA covers the organization, and it needs settling on either plan, Claude Team or Claude Enterprise.